**Q: `runner-scaffold.mjs`, Claude API skill. Need the CLI options. Also, Node only?**

The command-line flags are `--variant`, `--model`, `--reps` and `--timeout-s`. For `--variant`, keep in mind that variant directories must be named exactly `baseline` or `v<N>` (`v1`, `v2` and so on), because the report builder silently ignores other names.

The script is not tied to Node. Run it with `node` or `bun`, whichever is on your PATH. Expect the first run to exit with code 2 until you, the user, run it once with `--approve-harness` to clear the harness-integrity gate. When neither runtime is installed, there is no need to add one, since the runner can be written in the project's own language.